**Planning note: why text extraction gets a snippet and form filling gets a procedure**

Two jobs in a PDF Agent Skill call for different amounts of instruction. (An Agent Skill gives Claude instructions through a main file, `SKILL.md`, plus optional linked files.) Anthropic's examples show how to treat each job.

The Skill with `name: pdf-processing` advertises in its `description` that it extracts text and tables from PDF files, fills forms and merges documents. The description also says when to use it: when working with PDF files, or when the user mentions PDFs, forms or document extraction.

Extraction fits in the "Quick start" section as a few lines of Python:

```python
import pdfplumber
with pdfplumber.open("file.pdf") as pdf:
    text = pdf.pages[0].extract_text()
```

Form filling is kept out of `SKILL.md`. It appears under "Advanced features" as a link to `FORMS.md`, next to `REFERENCE.md` for all methods and `EXAMPLES.md` for common patterns, and Claude loads each of the three only when needed.

Filling a form is a complex operation, so its instructions should be a sequence of clear steps, which prevents Claude from skipping critical validation. Anthropic's form filling workflow has five:

1. Run `python scripts/analyze_form.py input.pdf`, which saves the fields and their locations to `fields.json`.
2. Edit `fields.json` to add a value for each field.
3. Run `python scripts/validate_fields.py fields.json`, and fix any validation errors before going on.
4. Run `python scripts/fill_form.py input.pdf fields.json output.pdf`.
5. Run `python scripts/verify_output.py output.pdf`, and return to Step 2 if verification fails.

One check comes before the form is filled and another comes after. For a particularly complex workflow, add a checklist of the steps for Claude to copy into its response and mark off, so that you and Claude can both see how far the job has come.